**Turning owner answers into a finished threat model**

Once the application owner has explained how a program is deployed, a draft threat model needs three edits: new likelihood and impact values in the Threats table (section 4), resolution of each open question in section 5 that the answers cover, and additional threats that the deployment context implies. The schema stays unchanged, and the refined model is saved as `THREAT_MODEL.md` in the target directory. In the Claude Cookbook vulnerability detection agent, published April 22, 2026 for the Python Claude Agent SDK, these instructions are the interview prompt, stored as `INTERVIEW_PROMPT`.